**At what point can sales tell a customer that ZDR applies?**

*We're setting up zero data retention for customers of our Claude product, and sales is eager. What's the sequence, and when can they say it's live?*

On Claude Platform, Claude Platform on AWS and Claude Models on Google Cloud (Anthropic managed or Google managed), setting up zero data retention (ZDR) for end customers takes three steps:

1. Get Anthropic's terms.
2. Have an admin accept them.
3. Check eligibility, mark the eligible end customers, and move their traffic.

Sales should wait until four things are true for that customer: access is on, you've recorded that the customer is eligible, you've marked them, and you've moved their traffic. Accepted terms alone aren't enough.